**Q: Re-ran setup on the road trip planner and got `refusing to apply`. I assume the fix is just adding `--force`?**

Not as a first move. In the road trip planner quickstart (`anthropics/claude-quickstarts`), `./agents/setup.sh` runs `ant apply --yes agents environments vaults`. On a re-run, that command normally publishes your file edits onto the same Managed Agents resources it created earlier.

The `refusing to apply` message means something happened outside those files: a resource was changed or archived in the Console. The quickstart's CLAUDE.md tells Claude to show the user the reason for the refusal before reaching for `--force`. Read that reason first and find out which resource was changed or archived before deciding whether to force the apply.